After raising the effort level (the setting that trades cost for intelligence) on an astronomy-club observation logger's coding agent, the developer notices a few replies ending mid-edit. A likely suspect is the output cap, his limit on tokens per turn.

Anthropic's SWE-bench Pro runs used a cap of 16,384 tokens per turn, and it cut attempts short only at higher effort:

- Claude Opus 5.5: 2 attempts at `xhigh`, none at `low`, `medium` or `high`.
- Claude Fable 5.2: 8 of 463 attempts at `high`, counted as failures, and none at `low`.
- Claude Sonnet 5.5: none at `medium` or `high`.

A cap that never interfered at one setting can therefore start cutting work at the next one up. Whenever he changes model or effort, he should count the cut-off attempts on his own tasks and revisit the cap.